**Telling `toolu_def456` from `srvtoolu_abc123`**

Two IDs show up in a sample exchange where Claude Opus 5.6's code queries your database. `srvtoolu_abc123` is the `id` of the `server_tool_use` block that holds the code. `toolu_def456` is the `id` of the `tool_use` block that the code produced when it called your tool. Your `tool_result` cites `toolu_def456`. When the code finishes, the Claude API's `code_execution_tool_result` block cites `srvtoolu_abc123`. In both result blocks the citing field is `tool_use_id`. This pattern comes from programmatic tool calling, which requires `code_execution_20260120` or a later code execution tool version.